**Server-side fallback and per-model rate limits**

Server-side fallback, the Claude API beta that retries refusals on another model, charges rate limits attempt by attempt:

- Every attempt that runs counts against the limits of its own model, even if that model declined.
- A turn served by sticky routing, which goes straight to the fallback model, counts against that model's limits alone.
- An attempt blocked by a rate limit consumes no tokens and is counted as one request.